**Q: Clicking a link in my MCP app widget does nothing. I tried `<a target="_blank">` and then `window.open`. What's the right way to send someone to an outside page?**

Use `app.openLink`. According to the widget-templates reference of the `build-mcp-app` skill, part of the mcp-server-dev plugin in anthropics/claude-plugins-official, the sandbox blocks both `window.open` and `<a target="_blank">`, so outbound links from a widget go through `app.openLink`. Here `app` is the instance of the `App` class from `@modelcontextprotocol/ext-apps` that each widget template creates, as in `new App({ name: "Chart", version: "1.0.0" }, {})`. The reference gives this advice among the carousel patterns that it says tested well.